**Q: We embed Anthropic Sandbox Runtime (srt) on Linux and ship our own seccomp helper, built a while ago. I assume srt would warn us if that helper were too old to block nested namespaces?**

It would not. A seccomp helper built before the srt release that added the namespace limit imposes no limit at all, and nothing says so. This applies to a helper that an embedder supplies through `seccomp.applyPath` or `seccomp.argv0`.

The limit matters because every write deny on Linux is a read-only bind mount, and a command that can create a user namespace gets a private copy of the mount tree from which those binds can be removed. The fix is to rebuild your helper from the `vendor/seccomp-src` directory of the current release.